**Q: We keep design work in Figma and files in SharePoint. I heard the discovery skill in the Brand Voice plugin only handles Notion and Google Drive. True?**

No, its list is longer than that and covers both of your tools. The discover-brand skill in the Brand Voice plugin, available in the Claude marketplace, orchestrates autonomous discovery of brand materials across enterprise platforms. Its description names nine of them: Notion, Confluence, Google Drive, Box, SharePoint, Figma, Gong, Granola and Slack. The skill shares its name with the plugin's /discover-brand command and its discover-brand agent.